**Linting only .js and .ts files from a Claude Code hook**

To lint an edited file from a hook, a script needs the file's path and a test of its extension. The path comes from the hook's input, captured with `input=$(cat)` and queried with jq:

```bash
file_path=$(echo "$input" | jq -r '.tool_input.file_path')
```

Files ending in .js or .ts are then passed to `npx eslint "$file_path" 2>&1 || true`, and files with other extensions are not linted. Anthropic's plugin-dev plugin for Claude Code shows these steps in its "Common Hook Patterns" reference as the sample script check-quality.sh.